# Review comments on a draft help desk note about the Claude for Microsoft 365 add-ins

A help desk drafted a short note on Claude for Excel, PowerPoint, Word and Outlook. Four of its lines need correction.

**Draft: "Clear chat history in Settings to delete a conversation completely."**
This overstates the effect. The history is stored locally in the browser and can be cleared from Settings at any time, but only that browser copy is removed. The messages and attached files that Anthropic keeps are not deleted by this action.

**Draft: "The add-ins follow our organization's custom retention setting."**
They do not inherit custom data retention settings. The accurate statement is that inputs and outputs are deleted from Anthropic's backend within 30 days of receipt or generation, except in the cases outlined in the privacy article "How long do you store my organization's data?".

**Draft: "Missing chat history always means the user cleared it."**
The note should mention a known issue. Following the September and October 2026 Microsoft 365 updates on Windows, some users were missing both chat history and uploaded skills in the Claude add-in, and Anthropic was working with Microsoft on a solution.

**Draft: "Admins have no way to manage who gets these add-ins."**
The Microsoft 365 Admin Center is available for that purpose. Admins can use it to manage member access to all four Claude add-ins.